**Device-based Conditional Access and the Microsoft 365 connectors**

Device-based Conditional Access works with only one of the two Microsoft 365 connectors for Claude Desktop on third-party inference. The local connector, built into the desktop app, supports it on managed Windows and Mac devices through brokered sign-in. The remote connector, hosted by Anthropic, does not support it, because its server-side token exchange has no device identity.